**Q: Our investment team has a target for how much of the portfolio should sit in private capital, and I keep getting asked how we plan new fund commitments to get there and stay there. Does the Chronograph LP plugin for Claude have anything for that?**

It does, under the name `chronograph-commitment-pacing-planner`. This part of the Chronograph LP plugin, which is listed in the Claude marketplace for limited partner (investor) teams, plans forward fund commitments so that you reach a target private capital allocation and then hold it. That planning task is what the plugin calls commitment pacing. The planner works from two things: your Chronograph portfolio data and a cashflow-projection model. A commitment pacing agent of the same name is also included.